"Build like an engineer. Think like a team of ten." This phrase summed up what one executive saw among the employees at his company who had adopted Claude Code most strongly. Building something useful no longer required a full development team, he said, and that made people feel powerful. He described their rate of progress as "stunning." The company was the product analytics provider Pendo, and the speaker was its Chief AI Officer, Zain Lakhani.